**Claude API eval: where do I log attempts that returned nothing gradable?**

Write them to `errors.jsonl`, a sidecar file kept next to the main results. Any attempt that never produced a scorable output belongs there, tagged with a failure class: harness/serving error, timeout, or served-model mismatch (a different model answered than the one you requested).

Keep such attempts out of `results.jsonl`, for three reasons. The row would occupy the `(case, rep)` slot, which identifies one repetition of one test case. It would block resume, because an interrupted run could not pick that slot up again. It would also score a plumbing problem as a model failure. A timed-out attempt, for example, gets one entry in `errors.jsonl` and no result row.